After defining a unit conversion function for Claude to call, Lena assumes she must stand up a separate service to host it, and she starts sketching a deployment.

The TypeScript Claude Agent SDK has an in-process MCP server for this job. A custom tool created with `tool()` is wrapped by `createSdkMcpServer`, which takes a name, a version and an array of tools:

```typescript
import { createSdkMcpServer } from "@anthropic-ai/claude-agent-sdk";

const converterServer = createSdkMcpServer({
  name: "converter",
  version: "1.0.0",
  tools: [convert]
});
```

`convert` is the value that her `tool()` call returned. Defining the server is only half of the registration. She then passes it to `query` through the `mcpServers` option, written as `mcpServers: { converter: converterServer }`. One server can hold several tools, so a database tool or an image renderer could later join the same `tools` array.